MCP servers set up on a machine or account can attach to a Claude Agent SDK session that never asked for them, adding their tool definitions to each request the agent makes. An unattended job such as the Claude Cookbook's Python scheduled repository reviewer keeps them out so that only servers declared in its own configuration are present, which for that reviewer means zero servers. The switch that enforces this isolation is `strict_mcp_config=True` on `ClaudeAgentOptions`.